**Q: Zoom's whiteboard collaborator path is singular, so I assume the project one is `/whiteboards/projects/{projectId}/collaborator` too?**

No, the project path is plural. The Zoom Whiteboard API uses `collaborator` for whiteboards but `collaborators` for projects, as shown in the Whiteboard reference of the partner-built Zoom plugin for Claude:

```
GET    /whiteboards/projects/{projectId}/collaborators
PATCH  /whiteboards/projects/{projectId}/collaborators
POST   /whiteboards/projects/{projectId}/collaborators
DELETE /whiteboards/projects/{projectId}/collaborators/{collaboratorId}
```

A GET request lists the project's collaborators, PATCH updates them, and POST shares the project to new users. To remove a collaborator from a project, send DELETE to the same plural path with `{collaboratorId}` appended. All four operations fall under the Project tag.